SEP-1046, titled "Support OAuth client credentials flow in authorization", is a Standards Track proposal for the Model Context Protocol (MCP). Darin McAdams created it on 2025-07-23, and it has since reached Final status. The document is preserved as a historical record of the design as it was accepted, so changes made to the protocol after finalization do not appear in it. For authoritative requirements on MCP authorization, an implementer should consult the current MCP specification and its changelog rather than the text of SEP-1046.